To keep Claude off in a Slack channel set up for Claude Tag and managed with the Anthropic Terraform provider, the configuration has to say so explicitly. Omitting or deleting the setting makes Terraform clear what the channel stores, and the channel then inherits it. Since Claude is on when nothing sets the value, a channel whose stored `false` is cleared can end up with Claude on. The safeguard is `enabled = false` in the `settings` of the `anthropic_beta_claude_tag_slack_channel` resource.

```terraform
resource "anthropic_beta_claude_tag_slack_channel" "example_beta_claude_tag_slack_channel" {
  slack = {
    channel_id   = "C0456EFGH"
    workspace_id = "T0123ABCD"
  }
  settings = {
    enabled = false
  }
}
```